Hosting rules for an Inference hooks endpoint cover the scheme, the port, the network, and the certificate. The endpoint is where Anthropic requests verdicts from a Claude Enterprise organization's AI security server (no other organizations have the feature). Its URL uses `https://` on port 443, its host is publicly routable, and its certificate validates against the public CA trust store. Addresses in private, loopback, or carrier-grade NAT ranges are refused at connect time.